**Adding your own model to the `/model` picker in Claude Code**

The number of models you want to add decides the tool. A lineup of several, arranged and labeled your way, belongs in the `modelPicker` setting. A single unlisted model ID that you want to try, with the built-in aliases left untouched, needs only an environment variable. Claude Code orders the picker with built-in entries first, that single custom entry next, and appended `modelPicker` rows last. The variable that creates the single entry is `ANTHROPIC_CUSTOM_MODEL_OPTION`.